**Handling ephemeral API responses and uploads in agent context**

An uploaded file or a response from an ephemeral API may be hard for an agent to retrieve a second time. Dropping such a result from the context window loses information, which undercuts tool-result clearing, a Claude API feature meant for output that can be fetched again. The primitive to try first here is compaction, which condenses the conversation into a summary. Afterward, inspect how faithfully the summary preserved those hard-to-refetch results in particular. The Claude Cookbook frames this preference as something to validate against your workload.